A DevOps contractor copies a per-person Cowork report from one client to another. At the new client, which runs a third-party Cowork deployment, the report's email column comes back empty for every row.

The report groups on `user.email`, which first-party deployments include in Cowork's OpenTelemetry event attributes. On third-party deployments, `user.email` is absent. The export instead identifies users with `enduser.id`, a resource attribute that holds the signed-in user's identity. It exists on third-party deployments only and is controlled by the `endUserAttribution` setting.

He should change the report to group on `enduser.id` for this client and review `endUserAttribution`, since that setting governs the attribute. The original first-party client's report should not switch, because `enduser.id` doesn't appear there. Cowork monitoring is available on Team and Enterprise plans and exports events only after an admin configures the OTLP endpoint.